**Onfire and Its Account Intelligence Graph**

Onfire is an AI revenue-intelligence platform built for technical-buyer go-to-market (GTM) work. It appears on the Claude marketplace as a connector under the description "GTM intelligence, prospecting, and buying signals."

Onfire's Account Intelligence Graph, according to the platform's listing, blends two kinds of data. The first kind belongs to the customer: first-party data such as CRM (customer relationship management) records and trial signups. The second kind is Onfire's proprietary external data. Onfire says that AI refines the blend to surface high-intent buyers and accounts that fit the customer's ideal customer profile (ICP).

The listing names four components of the external data:

1. The public footprint of 50M+ engineers.
2. Community and event activity.
3. Granular technographics.
4. Real-time buying signals, which include signals from users posting anonymously.

The connector brings this intelligence into Claude, where it supports four kinds of work. A user can run AI prospecting, which ranks buyers and champions. A user can enrich contacts with verified emails and phones. A user can build account research briefs and source accounts in their own territory. Finally, a user can analyze community sentiment and intent.